**`"thinking.type.enabled" is not supported for this model`**

This Claude Code error means that your installed version is older than the minimum the selected model requires. The CLI sent a thinking configuration that the model no longer accepts, and the API answered with a 400:

```text
API Error: 400 ... "thinking.type.enabled" is not supported for this model. Use "thinking.type.adaptive" and "output_config.effort" to control thinking behavior.
```

Update, then restart Claude Code:

```bash
claude update
```

When upgrading isn't possible, run `/model` and choose Opus 4.6 or Sonnet 4.6.